**A dashboard in the browser, files on the desktop**

Say a dashboard is open in Chrome and the files downloaded from the work need handling on your computer. Begin the task right there by clicking the Claude icon in the toolbar to open the Claude in Chrome side panel, then resume that session in the Claude Desktop app for the file work. The handoff is possible because Claude Cowork in the cloud ties sessions to your account. On Enterprise plans, an owner must first enable both Claude in Chrome and Cowork in the cloud.